**Finding the bucket details and state in an activation response**

The account ID, bucket name and region of an AWS bucket appear together in one nested object of the example 200 response from the Claude API's `POST /v1/organizations/external_storage/{external_storage_id}/activate`. That object is `provider_config`, with the keys `account_id` (`"111122223333"`), `bucket_name` (`"acme-safety-retention"`), `region` (`"us-east-1"`) and `type` (`"aws"`). The storage's state is read one level down as well, at `status.type`, which the example shows as `"pending_configuration"`. Both objects belong to the `BetaExternalStorage` object returned by the beta Activate External Storage method.